`x-zm-signature` and `x-zm-request-timestamp` are the two HTTP headers a receiver reads to verify a Zoom webhook request. The first holds the request's signature and the second holds its timestamp. Verification needs both, since the timestamp is part of the string that gets hashed and the signature is what the result is compared against. The Express.js example in the Zoom plugin's `setup-zoom-webhooks` skill (anthropics/knowledge-work-plugins) reads them this way:

```javascript
const signature = req.headers['x-zm-signature'];
const timestamp = req.headers['x-zm-request-timestamp'];
```